An operations engineer named Tomás inherited a Zoom chat project that is split into two services, each with its own settings file. After a deployment, the project misbehaved in production even though it had worked on the previous developer's machine and both settings files were present.

The team-chat skill of the partner-built Zoom plugin, in Anthropic's knowledge-work-plugins repository, names this risk in its deployment troubleshooting guide. One listed reason that a Zoom Team Chat integration works locally and fails in production is the wrong env file, meaning the file of environment variables, being loaded at runtime. The guide ties the risk to split setups and gives this pair as its example:

```
team-chat-api/.env
chatbot-api/.env
```

For Tomás, the check is which of the two files each running service loaded. The guide lists missing env vars or secrets as a separate cause, so he should verify that as well.